Whether a skill may be removed through the Legal Builder Hub, in Anthropic's claude-for-legal repository, depends on whether the hub has a record of installing it. Two places hold that record: `~/.claude/plugins/config/claude-for-legal/legal-builder-hub/install-log.yaml` and the table of installed starter pack skills in CLAUDE.md. When the skill does not appear in these records, Claude must decline and let the user know. This check is the first safety rule of the hub's `uninstall` skill, which covers only community skills installed through the hub.